A Cowork project remembers its model choice in organizations that deploy Claude Desktop with their own model provider. Once the user picks a model in the project, tasks started on that project's page begin on the same model. The choice is limited to that project, so the user's other tasks and chats keep the models they already have.